**Developer API key scoping for tunneled MCP calls**

A Developer API key authenticates Messages API requests to a Model Context Protocol (MCP) server behind an MCP tunnel (research preview on Claude Platform) in one of two forms. In the first, the key is scoped to the workspace where the tunnel was created. In the second, the key is scoped to the organization, and the request adds the `anthropic-workspace-id` header with that workspace as its value. A CLI sign-in token for the same workspace works as well.